**Q: Claude in Microsoft Foundry: if metering is hourly, are we invoiced hourly too?**

No, invoices are monthly. The hourly part is reporting: each hour Anthropic sends the Azure Marketplace the quantity of Claude Consumption Units (CCUs) you've used. A CCU is the billing unit for Claude in Microsoft Foundry, priced at $0.01 USD.

Payment is in arrears only, so you are billed for usage after it happens, and prepaid credits aren't offered on this platform. The hourly CCU quantities are metered before tax. Tax is left to the Azure Marketplace, so a total built from CCU counts alone is a pre-tax number.